**The number 65532 in a Docker Compose MCP tunnel**

The ID 65532 turns up in two places when deploying a Claude Enterprise MCP tunnel. On the host, it is the owner and group of the `data` directory:

```bash
sudo install -d -m 0700 -o 65532 -g 65532 data
```

In the containers, it is the user, written `"65532:65532"`. All containers also get `read_only: true`, `cap_drop` set to `ALL`, `no-new-privileges:true`, and log limits of `max-size: "10m"` and `max-file: "3"`. These shared settings live in the `x-hardening` anchor of `docker-compose.yaml`, which each service pulls in through `<<: *hardening`.